**The Breakdown tab and Analytics API totals in Claude for Government**

The **Breakdown** tab on the Claude for Government Analytics page shows totals that match the beta Analytics API for the same UTC days. Totals elsewhere on the page can differ. They show Anthropic-managed and self-managed tiers one kind at a time, whereas the API counts both together. Their input tokens leave out input written to or read from the prompt cache, as the API's `uncached_input_tokens` does, while `total_tokens` includes it. They also follow your browser's time zone and include the latest usage.